**Q: How do I create a Confluence space through the API, and what can I look up about it afterward?**

Create it with `POST /api/v2/spaces` in the Confluence Cloud v2 API. The `confluence-api` skill reference in Anthropic's `claude-tag-plugins` repository lists the body fields as:

```
{"name","key","alias","description":{"representation":"plain"|"view","value"},"roleAssignments":[...]}
```

Several resources sit under `/api/v2/spaces/{id}/`. `labels` returns the space's own labels, while `content/labels` returns labels used on content in the space. `properties` holds arbitrary JSON and supports both GET and POST. `operations` returns permitted operations, and `permissions` returns the space's permission grants. Separately, `GET /api/v2/space-roles` lists the available space roles.